**Is there anything in the Claude marketplace for keeping an eye on a Plaid integration?**

Yes. The Claude marketplace on claude.com lists a plugin called Plaid Developer Tools, and its tagline states the purpose in one line: "Monitor, debug, and optimize your Plaid integration." Those three verbs cover watching how an integration is doing, tracking down problems in it, and improving it. The intended audience is developers who work with Plaid. The listing is at claude.com/marketplace/plugins/plaid, and the page carries an "Add to Claude" link that opens in a new tab.